**Threshold compaction block: the comparison boundary**

A threshold compaction block, created by compaction at a token threshold, narrows what the prefix check examines on models with preserved thinking such as Claude Fable 5.2. The check normally compares everything ahead of a resent thinking block with what was recorded. After the compaction block, it compares `system`, `tools`, and only the messages from that block on. Async tools add two items from before it: each tool call still running at the block, and that call's last result before the block.